**The PayPal connector for Claude is purely about money, so there's nothing in it for shipping, correct?**

Not quite: shipment tracking is part of it. The PayPal MCP server in the Claude marketplace lists two tools in that area, `create_shipment_tracking` and `get_shipment_tracking`. As the names indicate, one creates shipment tracking and the other retrieves it. They sit in the same tool list as the order tools `create_order`, `get_order` and `pay_order`, and the refund tools `create_refund` and `get_refund`. Those two tracking tools are the only shipping-related names in the list, so shipping coverage as listed is about tracking.